Some sessions that break in a rollback are only on hold, while others are over. This applies when self-hosted Claude Managed Agents goes back to 0.16.x or an earlier release, which can't always pick up a session that the newer release handled. In both cases, open a new session to keep working. A session that's gone permanently reports `unknown_error`. One that can resume once you upgrade again fails each turn with `model_request_failed_error`.